While setting up a smart-home hub, a user typed a device access token into the installer assistant, and the developer scrubbed it from the saved chat. Now the Claude API answers that chat with a 400, because the conversation before the replayed `thinking` blocks has changed.

Setting `prefix_mismatch_behavior: "drop_block"` is the wrong tool here. It leaves that thinking in the stored history. After removing a secret, personal data or injected text, the invalid thinking should be removed by hand, and the same applies where the setting cannot be sent or thinking is off.

The developer strips the block that the error names and every later `thinking` and `redacted_thinking` block, and leaves them out from then on. If the history holds `role: "system"` messages or two messages of the same role in a row, every such block must be stripped instead.